Storefront tool calls from the commerce-agents shopping agent have to reach the business's own code, while the loop runs elsewhere. On the Claude Agent SDK, the loop, caching and the `Skill` tool (reading `.claude/skills/<flow>/SKILL.md`) live in the Claude Code CLI that the SDK launches. Calls named `mcp__storefront__*` travel from the CLI into the host's process, where an in-process MCP server wraps `ShoppingToolExecutor`. A deployment supplies its own `StorefrontBackend` in production; otherwise `MockRetail` is used. The server is `shopping_tools.py`, part of the `shopping_agent_sdk` package.